**Exercise: repair a result row**

In an eval hill-climbing loop (`/claude-api hillclimb`), a Claude-powered app is rerun on a fixed eval each round, and `results.jsonl` gets one row per case per rep. Suppose a runner wrote this row, filling `model` from its config file:

```json
{"case_id": "case_17", "rep": 0, "prompt": "see dataset",
 "tags": ["hard", "topic-a"],
 "grade": {"pass": 1, "quality": 7.2, "why": "Cites two sources; balanced."},
 "model": "my-custom-model", "latency": 12.4,
 "usage": {"input_tokens": 1200, "output_tokens": 480}}
```

The team wants results grouped by topic. What needs fixing?

**Solution**

- `case_id` is fine. The identifier may be spelled `prompt_id`, `id` or `case_id`.
- `latency` is wrong. Perf keys are read by exact name, such as `latency_s`, `tool_calls` and `web_searches`.
- `why` doesn't belong in `grade`, whose dict form maps metric ids to numbers (a plain bool or number is also accepted). Judge reasoning goes in the optional sibling `explanation`, keyed by the same metric id and meant for judge-kind metrics.
- `prompt` should carry the full prompt text, since the report shows it.
- `tags` is ordered and `tags[0]` is the primary grouping key, so the topic goes first.
- `model` should be taken from the response. Cost is `model` × `usage`, plus `judge_model` × `judge_usage` when present, and a config value can bring a stale rate along after a model swap.

```json
{"case_id": "case_17", "rep": 0, "prompt": "...full prompt text...",
 "tags": ["topic-a", "hard"],
 "grade": {"pass": 1, "quality": 7.2},
 "explanation": {"quality": "Cites two sources; balanced."},
 "model": "claude-opus-5-6", "latency_s": 12.4,
 "usage": {"input_tokens": 1200, "output_tokens": 480}}
```

Two optional keys could still be added: `attachments`, a list of `{kind: "image"|"file"|"url", ref, alt?}` items displayed beside the prompt, and `meta`, any dict, which appears in the transcript header.